An admin opens an existing workspace in the Claude Console and finds that the **Enterprise Frontier Safeguards** card isn't selectable. On Claude Platform on AWS, that is expected when the workspace is on **Legacy ZDR**, a Legacy Zero Data Retention arrangement. The way into the beta for this organization is to make a new workspace and pick the card during creation.